A long answer that gets cut off inside a Java tool loop can be requested again with double the output budget. The loop still has to converge, so two guards apply: stop at a ceiling you pick, such as 8192, and change state only for truncated turns. Turns that finish normally fall through, letting the Claude API's beta `BetaToolRunner` append them and end once Claude makes no more tool calls. Truncation is detected with `BetaStopReason.MAX_TOKENS`, and `runner.setNextParams()` repeats the same conversation prefix with the higher limit.

```java
for (BetaMessage message : runner) {
    if (!BetaStopReason.MAX_TOKENS.equals(message.stopReason().orElse(null))) continue;
    long current = runner.params().maxTokens();
    if (current >= 8192) break;
    long doubled = Math.min(current * 2, 8192);
    runner.setNextParams(runner.params().toBuilder().maxTokens(doubled).build());
}
```